**Worked example: cart is paged, but cart was not deployed**

This example uses the fictional e-commerce stack from "Ship Your First Managed Agent", a sample workshop in Anthropic's anthropics/cwc-workshops repository on GitHub. The workshop includes `memory-seed/service-map.md`, a sample data file that tabulates the team, database and other dependencies of every service and then adds notes on database sharing.

Suppose the on-call engineer receives a page, an alert, for the cart service, and cart has had no deploy.

1. **Look up the paged service.** The service map lists cart under the storefront team, with db-primary as its database and no other dependencies.
2. **Find who else uses that database.** Checkout, owned by the payments team, also runs on db-primary. The map warns that heavy load on this database from either service hurts the other one.
3. **Weigh the missing deploy.** The map says that a cart page without a cart deploy is "very often checkout's problem". That wording makes checkout a likely suspect without proving it guilty.
4. **Read the shared metrics first.** Before cart takes the blame, the map advises checking the `db-primary` metrics.

The reasoning is symmetric. Had checkout been paged with no checkout deploy, cart would very often be the cause, and the same database metrics would be the place to look.

Two services fall outside this pattern. Inventory, owned by the supply team, has its own database, db-inventory, which nothing else reads, and a redis cache sits in front of its SKU lookups. Auth, owned by the identity team, has no database at all and depends on idp.internal. Neither has a database neighbour to suspect, since the map's lesson applies to services that share one.